Daniel maintains a research assistant whose memory store has two folders with similar names, one for current notes and one for archived notes. He wants a listing of the current notes only and fears that a filter on "notes" will also sweep in the archive.

With List Memories, a beta Claude API endpoint on Amazon Bedrock, the `path_prefix` query parameter compares whole path segments rather than raw characters. The value must also end with `/`, so Daniel writes `/notes/` and not `/notes`.

```
GET /anthropic/v1/memory_stores/{memory_store_id}/memories?path_prefix=/notes/
```

This request matches `/notes/todo.md` but does not match `/notes-archive/todo.md`. To see the archive, he sends a separate request with `/notes-archive/` as the prefix. Since the prefix shows up in request URLs, he keeps secrets and personally identifiable information out of it.